**`@anthropic-ai/sdk`**

`@anthropic-ai/sdk` is the npm package name of the Anthropic SDK for TypeScript, the library that lets server-side TypeScript or JavaScript applications reach the Claude API. The name has two parts: the scope `@anthropic-ai` and the package `sdk`. One command adds it to a project:

```sh
npm install @anthropic-ai/sdk
```

The same string serves as the module name when application code imports the client.